Training a new colleague, the lead administrator at a concert venue marks the clicks that can't be taken back. The venue's stage-scheduling agent runs on Claude Managed Agents, and both of them will handle risk detection flags on it.

She marks two actions. The first is archiving a session, which is one way to deal with an existing session that still has its original tools after a fix. An archive is permanent, and the archived session can lose its files. Updating the session's tools is the other option.

The second is dismissing a flag with **Dismiss session**, in the ⋯ menu on the session's row. It is meant for a flag that is a mistake, and a dismissal can't be undone either.